**How do I print what was said in a Managed Agents session using `ant`?**

*I sent a message and want the text back. Seeing it live would be nice too.*

List the session's events and extract the text, with the session ID in `$SID`:

```sh
ant beta:sessions:events list --session-id "$SID" --transform 'content.0.text' -r --format json
```

`--transform` takes a GJSON path, and `content.0.text` selects the text of an event's first content block.

Live viewing uses a different `ant` command, `ant beta:sessions:events stream`, and order matters there. The stream delivers only events emitted after it opens, so open it first and send your message second. Otherwise you can miss the early events.